Priya builds scheduling tools for a chain of veterinary clinics. She is ready to link Claude to the appointment system, but she has no credential to put in her deployment and wonders whether she can borrow the one a colleague uses for the pharmacy link.

She can't. In Claude Enterprise, each token for an MCP tunnel works for one tunnel only, so the pharmacy tunnel's token is useless for hers. Both token types come from an Owner, meaning someone with the Owner or Primary Owner role, who creates them in claude.ai and picks their lifetimes.

Priya asks an Owner for two things tied to her tunnel: a connect token (90, 180, or 365 days), which lets a tunnel client connect and receive requests, and a setup token (1 or 7 days), which lets the setup component manage the tunnel's certificate authorities.